**Decision guide: repository skills or attached skills in Claude Managed Agents**

Claude Managed Agents (beta) has two ways to deliver a skill, which is a `SKILL.md` file with optional supporting files. Attached skills are listed in the agent's `skills` array. Repository skills are found in a GitHub repository mounted on the session.

**Does the expertise belong with the code?** Keep it in the repository. A `github_repository` resource causes the root `.claude/skills` directory to be scanned at session start, and what is found becomes usable with neither an upload nor a `skills` entry.

**Will the session run in a self-hosted sandbox?** Then the repository route is closed. GitHub repository resources are unsupported in self-hosted sandboxes, and discovery operates in cloud sandboxes.

**Who can commit?** Mount a repository only if you trust it. When it accepts work from outside contributors, inspect `.claude/skills` first, because those files act as instructions for the agent.

**Is switching later costly?** The file format is not an obstacle. Uploaded custom skills and repository skills share one `SKILL.md` format. A custom skill is uploaded to the workspace and referenced by its `skill_*` ID, while a repository skill is committed.

**Must you pick one?** No, the two kinds coexist in a session. An agent can have the pre-built `xlsx` skill attached and also pick up a `code-review` skill from a mounted repository. A name collision does not hide anything either. When a repository skill has the same name as an attached skill, or as one from a second mounted repository, both stay available and each arrives with its own path.